At a hardware-store chain, a developer has just been handed a Claude Console Admin API key so that her inventory assistant's monitoring job can check throughput ceilings. She searches for a special setting that admin credentials should go in and considers writing her own loader for it.

No loader is needed. For Rate Limits API calls, the Anthropic SDK's default client reads the Admin API key from the `ANTHROPIC_API_KEY` environment variable, and the CLI reads it from the same variable. She sets it in the job's environment:

```bash
export ANTHROPIC_API_KEY="<your Admin API key>"
```

Then the Python client is created with no arguments:

```python
client = anthropic.Anthropic()
rate_limits = client.organization.rate_limits.list()
```

The value in that variable must be a valid Admin API credential. A key scoped to a single workspace doesn't work with these endpoints.